**`slab/`** and **`safeguards-data/slab/`** are the prefixes to watch in your Amazon S3 bucket when confirming that a workspace has switched to customer-owned storage under Enterprise Frontier Safeguards (EFS, in beta). Send test requests with no sensitive data until new objects arrive under one of them. Then wait 10 more minutes, because Anthropic's servers don't all pick up the change at once. Keep to test requests until the wait ends, since Sealed Safety Data might go to Anthropic-managed storage.